**Surely the Managed Agents session response tells me which workspace it's in? Or is there a Console URL that takes only the session ID?**

Neither exists. The session returned by Claude Managed Agents carries no workspace field, and the Anthropic Console has no session route that works without a workspace. The live trace URL always has this form:

```
https://platform.claude.com/workspaces/{workspace}/agents/sessions/{session_id}
```

When your API key belongs to a workspace other than the organization's Default one, you have to supply that workspace's ID yourself. There are two practical ways to get it. You can read it from the URL bar while you are in the Console, or you can store it as a config value next to the API key, so that your code has both. Only keys from the Default workspace can use `default` there.